**Which prompt caching method should a new Claude project start with?**

The recommended one takes a single argument and leaves the placement of the cache to the API. A Python developer adds `cache_control={"type": "ephemeral"}` at the top level of the `client.messages.create` call, and the Claude API caches the request's last cacheable block by itself, while the content blocks stay unmarked. This method is named automatic caching. Its alternative, manual cache control, puts markers on specific blocks and is meant for fine-grained control.

```python
response = client.messages.create(
    model="claude-opus-5-6",
    max_tokens=16000,
    system="You are an expert on this large document...",
    messages=[{"role": "user", "content": "List the open questions"}],
    cache_control={"type": "ephemeral"},
)
```